**Q: Which setting turns on Priority Tier for `claude-sonnet-5-6`? I can't find it.**

There isn't one, because Claude Sonnet 5.6 doesn't support Priority Tier. This is one of the migration changes that can affect your application even when every request succeeds.

It matters if you're migrating from Claude Sonnet 4.6, Claude Sonnet 4.5, Claude Sonnet 4 or Claude Haiku 4.5 and hold a Priority Tier commitment. Don't count on that commitment for the traffic you move to Claude Sonnet 5.6. Plan capacity for the new model without Priority Tier.